A disabled workspace feature is normal for in-house counsel, so it is handled with an explanation instead of an error. When `Enabled` is `✗` under `## Matter workspaces` in `~/.claude/plugins/config/claude-for-legal/corporate-legal/CLAUDE.md`, Claude is instructed to describe that state and, for anyone who does serve several clients, to suggest re-running setup with a private-practice setting:

```
/corporate-legal:cold-start-interview --redo
```

Reading that file and making this check is the first instruction of the `matter-workspace` skill in the claude-for-legal corporate-legal plugin.